Users of a genealogy app usually start with one census export, but a cousin often sends scanned parish records an hour into the research. The developer assumed that every document had to be known before the agent began.

A session in Claude Managed Agents (beta) accepts files at two moments. Documents on hand at the start go in the `resources` array of `client.beta.sessions.create()`. Late arrivals are uploaded through the Files API and attached to the running session through the session resources API. In the Python SDK, with `file` as the uploaded record:

```python
resource = client.beta.sessions.resources.add(
    session.id,
    type="file",
    file_id=file.id,
)
```

Each session supports a maximum of 500 files, which matters for a family with a large archive. On Amazon Bedrock, sessions get files without the Files API.